**Before I enforce the thinking prefix check, how can I tell whether my production traffic would fail it?**

Log `thinking_mismatch_allowed` entries. With the `thinking-binding-controls-2026-08-01` beta header on Claude API requests, `input_transformations` can contain entries of this type, which was added on September 14, 2026 as the second entry type.

Each entry names a thinking block that failed the prefix check but still reached the model unchanged, because the API wasn't enforcing the check on that request. The entries help you locate places where your application edits `system`, `tools`, or earlier messages.

A practical order is to send the header, collect these entries from real traffic, trace them to the edits behind them, and then turn on enforcement with `prefix_mismatch_behavior`.